**Q: So the Zoom interface shows up fine in my macOS app, everything looks normal, and then it just won't get into the meeting. What's usually behind that?**

That symptom has its own branch in the fast decision tree of the Meeting SDK macOS 5-Minute Preflight Runbook, a file in the partner-built Zoom plugin in the anthropics/knowledge-work-plugins repository. When the UI loads but cannot join, the runbook points to a wrong role, ZAK or password field, or to invalid meeting data. The ZAK is the credential it lists for host start flows when needed. Check that the role matches the credentials you send, review the ZAK and password fields, and verify the meeting data; the identifiers the runbook lists are `meetingNumber` and password.